# Troubleshooting: a Security posture attestation is present but disagrees with stored activities

These entries cover the daily comparison of stored Activity Feed attestation activities with the Claude Compliance API's Security posture endpoint, for controls whose entry includes an `attestation`.

**Symptom: no stored activity, or all are older than `attested_at`.**
This is row 10 of the decision table, a Look into. The activity may be late, but the feed also does not record every change: an attestation can be older than the first feed activity for its control, and a change rarely has no activity at all. Follow the placeholder rules. Read the feed again, and store and flag a placeholder (a stand-in for the missing activity) only if nothing arrives within 15 days. On your first run, store it immediately with no review.

**Symptom: times agree, yet `state` is `review_due`, `check_passing`, or `setting_changed`.**
With a newest activity of `attested`, `changed`, or `renewed`, this is Expected. The attestation is not in effect. Act once per new state and do not wait for an activity to confirm it. The once-only rule resets if `state` returns to `in_force`.

**Symptom: the newest activity is later than `attested_at`.**
For an `attested`, `changed`, `renewed`, or `cleared` activity, look for a second activity from almost the same time. If one exists, the verdict is Expected, because changes made that close together can be stored in either order. If none exists, it is a Look into, and the action is to contact Anthropic support once.

**Symptom: times agree and `state` is `in_force`, but `status` does not pair with the activity's value.**
For an `attested`, `changed`, or `renewed` activity, this is a Look into. Contact Anthropic support once, after the next run that reads the organization shows the same mismatch.